**To save a step, I figured guardrails only need to run when the Claude for commerce merchant agent first proposes something. Is that how the reference works?**

The reference checks twice. In the open-source Claude for commerce blueprint, each write from the merchant agent becomes a staged change that waits for a person's approval. Guardrails run when the change is staged and run again when it is applied, so clearing the first check is not sufficient. The limits involved include maximum price move, promotion depth, restock size, campaign budget, and protected fields. A proposed restock, for instance, is measured against the restock size limit at both moments.